Turning a plain-language description of a system into a complete diagram is a job that a user can hand to their agent, according to one Claude marketplace listing. The same listing says that code or conversations can serve as the starting material for rich technical docs, and that files can be managed across the user's workspace. All three claims come from the entry for Eraser, and the workspace in question is the user's Eraser workspace.